When the train score of a Claude-powered app keeps climbing across tuning rounds while the held-out test score stays flat, the improvement is not carrying over to unread cases. Listing both scores side by side for every round makes that growing separation visible, and the closing report of `/claude-api hillclimb` should call it out in words instead of leaving the reader to notice. The name for this round-by-round view of train against test is the generalization-gap trajectory.